**`spinnerTipsEnabled` and model names in Claude Code's transcript mode**

`spinnerTipsEnabled` is a setting that Claude Code 1.0.112 added on September 12, 2025, to let users disable spinner tips. The same version changed transcript mode, which was then opened with Ctrl+R, so that it showed the model used to generate each assistant message. The transcript keybinding moved to Ctrl+O in 1.0.113 on September 13, 2025.